Someone partway through connecting a Discord bot to Claude Code needs to know what to do next, and the Discord plugin answers according to three states. A missing token means running `/discord:configure <token>`. A saved token with the pairing policy and no allowed senders means sending the bot a DM and approving the code it returns:

```
/discord:access pair <code>
```

A saved token with someone already allowed means setup is ready, and a DM to the bot reaches the assistant. This advice comes at the end of the status report produced by the `/discord:configure` skill.